The Claude Code team wrote what Fiona Fung called "a pretty good six month roadmap" when she first joined it. Fung, Director of Engineering for Claude Code and Claude Cowork, said at Code w/ Claude SF 2026 that the roadmap was out of date by month three. The cause she gave was Claude Code itself: so many things changed because of it that the plan no longer held.